**Code review: metric definitions for a hillclimb/v2 `state.json`**

This review covers a custom adapter, the component that writes `state.json` for the hillclimb renderer to turn into `report.html`. The submitted `metrics` array was:

```json
[
  { "id": "tone", "label": "Tone and helpfulness rating", "kind": "judge" },
  { "id": "errors_found", "kind": "float" },
  { "label": "Correct", "kind": "binary" }
]
```

The author noted that `tone` is scored from a rubric topping out at 5, and that fewer `errors_found` is the goal.

*First entry.* With no `scale`, a judge metric is assumed to have an upper bound of 10, the same default that float metrics get. A five-point rubric needs `"scale": 5`. The label is also too long: the legend truncates with an ellipsis, so keep it to 14 characters or fewer.

*Second entry.* The `better` field defaults to `"higher"`, and delta colouring follows it. For a count that should fall, set `"better": "lower"`. With the label omitted, the legend shows the id `errors_found`, which at 12 characters fits.

*Third entry.* The `id` is missing. It is required, because it is the key used in `scores{}`, and a label does not replace it. Omitting `scale` is fine here, as binary metrics default to 1.

The revised version:

```json
[
  { "id": "tone", "label": "Tone", "kind": "judge", "scale": 5 },
  { "id": "errors_found", "kind": "float", "better": "lower" },
  { "id": "correct", "label": "Correct", "kind": "binary" }
]
```